Refine is the third step of the Description-Discernment loop in the AI Fluency Framework on Claude Academy. It acts on what the person found while evaluating Claude's work in the Discern step. Three actions belong to it: giving Claude feedback on what worked and what didn't, clarifying or adjusting the description as needed, and requesting iterations until the person is satisfied with the result.